Paying before use or paying after use is one of the practical choices in buying Claude Enterprise, where tokens consumed in Chat, Claude Code, or Cowork are billed at standard API rates on top of the seat fee. An organization that prepays by purchasing credits is on the self-serve plan, which is bought online. An organization that is billed each month for consumption already incurred, in arrears, is on the sales-assisted plan set up with Anthropic's Sales team.